**Q: Some of our staff use Claude Desktop rather than the terminal. How do their sessions get our Claude apps gateway rules?**

Claude Desktop's tabs run on embedded Claude Code sessions, and their model requests go through the Claude apps gateway. Desktop hands each session a policy that it builds from the configuration the gateway serves it at `/user/bootstrap`. That configuration contains the model allowlist, disabled tools, and egress allowlist derived from the matched policy's `cli` or `code` block, plus the `desktop` overlay. Machines that only run Claude Desktop also need `parentSettingsBehavior: "merge"` in managed settings, because otherwise Claude Code can ignore what Desktop passes it when an admin source supplies the machine's managed settings.